**Does Anthropic host the desktop Claude clicks around in?**

*My understanding was that if I use the computer toolset in the Python SDK, a virtual desktop gets provisioned for me. Where do I find it?*

The SDK toolset doesn't provision one. With the browser and computer toolsets in Anthropic's Python and TypeScript SDKs (both in beta), the work is divided in two. The SDK runs the loop and applies whatever checks you configure, for example an approval callback or a URL policy for `navigate`. The desktop or browser comes from your side, together with a driver, which is the code that operates it.

Supplying a driver doesn't have to mean writing one. Start from a provider's driver: Daytona publishes one for the computer toolset, and E2B publishes drivers for both the browser and computer toolsets.